**Would `*.github.com` work as an allowlist entry for outbound traffic from self-hosted Claude Managed Agents sandboxes?**

No. The egress gateway, the proxy between your sandboxes and the internet, connects only to hosts in the server's `egress.allowed_hostnames` setting, and that setting takes exact public hostnames with no wildcards. Write each host out in full, as in this excerpt from `cma-server-values.yaml` on Kubernetes:

```yaml
server:
  config:
    egress:
      allowed_hostnames:
        - api.github.com
```

The list has to cover more than the APIs that your credentials are for. With the gateway on, sandboxes have no other way to the internet, so add every host that your agents' commands download from.